Kenji manages an engineering group and needs a Linear query limited to his team, with two other conditions where either one is enough.

The linear-api skill's reference, in Anthropic's claude-tag-plugins repository, explains how filters in the Linear GraphQL API combine. Filters on related objects nest, so the team is matched through its key: `{ team: { key: { eq: "ENG" } } }`. Boolean logic is written `{ and: [ {...}, {...} ] }` or `{ or: [ {...}, {...} ] }`. Top-level fields inside one filter object are implicitly AND'd, so placing them side by side requires all of them.

Kenji needs an explicit `or` for his either-or part:

```graphql
{ and: [
  { team: { key: { eq: "ENG" } } },
  { or: [ { priority: { eq: 1 } }, { title: { contains: "crash" } } ] }
] }
```